Marek maintains a huge repository and prefers to run each stage of a migration himself. He has no room to duplicate the code, and he expects to lose his place between work sessions.

The Code Modernization plugin for Claude Code can be used step by step with these two commands:

```
/code-modernization:modernize-preflight <name> --source <path to your code>
/code-modernization:modernize-status <name>
```

The first points the plugin at the code. `<name>` is a short label of his choice, made of letters, digits, `-` and `_`. The `--source` option makes a link at `legacy/<name>` and copies nothing, so the repository stays where it is. Each command ends with a "next step" line that he follows. When he returns after a break, the status command, which can be run at any time, says where the work stands and gives the exact next command.